Media streams should always be released once diagnostics have finished, according to the Zoom plugin's Diagnostic Page Pattern example for the Zoom Probe SDK. The example handles this in two steps, releasing the given stream through the `Prober` instance and then calling that instance's `cleanup()` method:

```javascript
export function cleanupStream(stream) {
  prober.releaseMediaStream(stream);
  prober.cleanup();
}
```

Both steps are wrapped in one exported helper that takes the stream as its argument, named `cleanupStream`.